**Finding the real S3 folder behind a `{session_id}` template**

A folder template such as `s3://acme-agents/outputs/{session_id}/` cannot be resolved before the session has an ID, so the Create Session response of Managed Agents (beta) on Amazon Bedrock reports the finished location. The placeholder is replaced by the session's ID and a single trailing slash closes the path. Look for it in the session's `resources` array, on the entry whose `type` is `s3_mount`, in the `s3_uri` field:

```json
"s3_uri": "s3://acme-agents/outputs/sesn_011CZkZAtmR3yMPDzynEDxu7/"
```